**`stopReason()` as a check before running a streamed tool call**

Code should consult `stopReason()` before it executes a tool call taken from a streamed Claude response in the Anthropic Java SDK. The stop reason is part of the final message built by `MessageAccumulator`, the helper that assembles streaming events. The check matters because tool input that was cut off comes back from the accumulator as `{}`, and so does input that isn't valid JSON. Look at both the stop reason and the input itself, and run the tool only after that.